When a Shopify store is failing to convert, the merchant needs to learn which step loses sales and whether tracking issues are involved. A skill in the Claude marketplace plugin Shopify Sales & CRO Skills - Automations.app does this diagnosis from the store URL together with aggregate funnel data, and it then recommends a measured fix. The skill's name is shopify-conversion-funnel-diagnostics.